In task budgets, the Claude API beta (header `task-budgets-2026-03-13`) that sets an advisory token total for an agentic loop, the countdown measures tokens Claude has processed in the current loop. Tokens that a client resends between requests are not what it reflects. This matters for any client that attaches the full conversation history to each follow-up request, since the count kept on the client side might then differ from the budget that Claude is tracking.